To express the state of the network, the Zoom Video SDK for Windows defines five constants: `ZoomVideoSDKNetworkStatus_Good`, `ZoomVideoSDKNetworkStatus_Normal`, `ZoomVideoSDKNetworkStatus_Poor`, `ZoomVideoSDKNetworkStatus_Bad` and `ZoomVideoSDKNetworkStatus_Connecting`. They are documented in the Windows API reference of the partner-built Zoom plugin, a Claude plugin kept in the anthropics/knowledge-work-plugins repository. Their shared prefix is the name of their C++ enum plus an underscore, and that enum is `ZoomVideoSDKNetworkStatus`.

```cpp
ZoomVideoSDKNetworkStatus status = ZoomVideoSDKNetworkStatus_Poor;
```